**How to do a first Binder Gauntlet run on the PD-L1 sample**

The binder-gauntlet skill in anthropics/life-sciences designs de novo miniprotein binders and ships a public sample target, the IgV domain of human PD-L1. A first run goes as follows.

1. Fetch the sample into an empty folder outside the repository, and create `TOOLS.md`, the file that tells Claude how to call each tool on your machine:

```bash
git clone https://github.com/anthropics/life-sciences ~/life-sciences
mkdir ~/binder-run && cd ~/binder-run
sh ~/life-sciences/binder-gauntlet/sample/fetch-sample.sh
cp ~/life-sciences/binder-gauntlet/TOOLS.md.example TOOLS.md
```

2. Make sure the working folder holds `target/`, `controls/` and your filled-in `TOOLS.md`. Leave `ground-truth.yaml` behind. It is the answer key, it stays in the repository, and it should not be opened or placed where the session can read it before a run.

3. Follow section 7 of the guide. The script has downloaded the database entries for the control panel, all of them public sequences. The workflow has Claude cut them into `controls/panel.fasta`, with the chain and residue range noted for each record.

4. When the run is over, score it against `ground-truth.yaml` and `rubric.md`.

5. Read a pass narrowly. The sample README says that passing proves three things: your tools, your `TOOLS.md` and your reading of the rubric. It is not an accuracy estimate for anything else.

When you move on to a target of your own, keep its files out of the clone. The sample README states that your own target files are never checked in to the anthropics/life-sciences repository.